`drive()` in the Sentry autofix quickstart (anthropics/claude-quickstarts) is a single code path that serves three cases: a first connect to a Managed Agents session, a reconnect, and a restarted host. It opens the stream, replays `events.list`, and then tails new events. Since past events are replayed, the quickstart's CLAUDE.md requires any new event handling to stay idempotent against replay, meaning that seeing an event again causes no repeated action. The `answered` set is the model to follow: it keeps a tool call from being answered twice.